**Why SEP-2260 rejected soft deprecation**

SEP-2260, a Model Context Protocol (MCP) proposal created on 2026-02-16, gave two reasons for refusing soft deprecation, the option of merely discouraging standalone server-initiated requests with **SHOULD NOT**. First, MCP never intentionally supported servers sending `roots/list`, `sampling/createMessage` or `elicitation/create` outside a client request. Second, leaving the pattern ambiguous prevents transports from being simplified. The proposal therefore prohibited those standalone requests, with an exception for the server's `ping`. Its text is preserved as a Final record of the accepted design, and the current specification is authoritative.